**Agent SDK app not receiving messages from my Claude Code sessions**

*My Agent SDK app on Linux sets its own `CLAUDE_CONFIG_DIR`, and messages from my regular Claude Code sessions get refused. What's going on?*

Claude Code v2.1.349 and later can refuse cross-session messages from sessions whose config directory differs from the app's. This can happen when the app sets `CLAUDE_CONFIG_DIR` and also excludes the `user` setting source.

On macOS or Linux, the fix is to set `crossSessionInbound`, the setting that controls incoming messages from other sessions, to `accept` in the Agent SDK's `settings` option. The value to supply there is:

```json
{
  "crossSessionInbound": "accept"
}
```

With `accept`, Claude Code delivers each message to Claude, so choose it only if you trust the sessions that are able to message your app.